# Troubleshooting: Security posture events missing from the SIEM

These entries apply to an integration that reads `org_security_control_attestation_updated` activities from the Claude Compliance API Activity Feed on a schedule and forwards them to a security information and event management (SIEM) system. The activities report changes to attestations, people's recorded statements about security controls. The integration needs a Compliance Access Key that covers the organization and has the `read:compliance_activities` or `read:org_audit` scope.

## The request succeeds but `data` is empty

This is a valid response. Changes made before the feed began recording these activities for the organization are not in it, and nothing appears until an attestation is made or changed. Check that the organization has Security posture activities. Then have a person attest to a control and repeat the request after a while.

## Some attestations never arrive

The likely cause is a reader that only moves forward, from a saved cursor or a `created_at.gte` value that keeps advancing. The Activity Feed usually indexes with a 1-minute lag, but any Security posture activity can become queryable later than that, carrying a `created_at` already in the past. A forward-only reader has passed that timestamp and never sees the activity.

Replace it with a fixed look-back: every run reads the last 4 hours again. Schedule runs as often as your alerts need, for example every 5 minutes.

## The same event appears repeatedly

Consecutive 4-hour windows overlap, so each run returns activities that earlier runs saw. Deduplicating on the activity `id` is required.

## An activity surfaced days late

Run the same read loop once a day with a 15-day look-back in place of 4 hours. That daily pass reads an activity that becomes queryable as much as 14 days after its `created_at`.